Two outcomes are possible when an automatic raise of a member's spend limit is reverted. Either the limit is removed and an inherited limit applies again, or the member's earlier per-user amount comes back. The Anthropic Terraform provider (public beta) labels these variants `inherited` and `amount`. The earlier amount is a non-negative integer decimal string, expressed in the minor unit of the limit's `currency`. Both variants sit under `items.auto_raise.reverts_to` in the `anthropic_beta_effective_spend_limits` data source.

```hcl
data "anthropic_beta_effective_spend_limits" "report" {}

output "earlier_limits" {
  value = [for row in data.anthropic_beta_effective_spend_limits.report.items : row.auto_raise.reverts_to.amount if row.auto_raise != null]
}
```